**Two quick ones on Resumable Messages: which event hands me the token, and what if the follow-up request carrying it crashes?**

The resumption token comes in the `message_delta` event of the Messages API stream. Resumable Messages is in beta and has to be enabled on the request. Look for the token when the stream ends with a stop reason after reaching `max_tokens` or the server timeout, and resume if it is there; the server timeout can sometimes produce a `timeout_error` instead. For your second question: when the stream fails on a request that sent a resumption token, send that request again with the same token. So hold on to the token after you've sent it, because your retry needs that exact value.